An error message that mentions a "Bundle Domain" puzzles a developer at a bicycle-sharing company. He sent only a host list while trying to stop Claude from contacting a retired station-status server.

Bundle Domain is the name that the Claude Tag API reference and its error messages use for a domain entry, a rule in a Bundle that allows or blocks requests. The API is in beta and limited to Claude Enterprise organizations. Adding an entry with `POST /domains` requires two objects: `match`, which selects the requests, and `action`, which says what happens to them.

```json
{
  "match": {"hosts": ["legacy.example.com"]},
  "action": {"type": "block"}
}
```

Sending `{"type": "allow"}` as the action makes an allow entry instead. C# and Go capitalize the two fields as `Match` and `Action`, and Rust calls the first one `request_match`.